So that trainees could start using a new tool immediately, PwC removed the barriers to installation and handled the security hurdles before its training session, partner Ussama Baggili said in a Q&A with Anthropic. The main fix was a script of a single line that installed everything participants needed. It was written for Claude Code, whose installation Baggili described as potentially complex when package installations are restricted.